`get_financial_line_item_from_identifiers` is the data call cited for raw quarterly financial figures in the appendix of the S&P Global earnings-preview-beta report template (anthropics/financial-services). The appendix entry carries the label S&P Capital IQ followed by the exact call and its arguments. The pattern for revenue is:

```
get_financial_line_item_from_identifiers(identifier='[TICKER]', line_item='revenue', period_type='quarterly', period='[Q# FY####]')
```

Other entries use the same call with a different `line_item`, including `diluted_eps` and `gross_profit`.